HD Video Upscaler, a plugin in the Claude marketplace, offers two ways to set how far a video from a MegaScenes library is upscaled. One way is by factor, with a choice of 2x or 4x. The other is by target resolution, where the options are 1080p, 1440p and 2160p. That makes five settings in all: two multipliers and three fixed resolutions.